**Keep the toolset, drop the web tools**

*My Claude agent doesn't need the web. How do I express that in the file I sync with `ant apply`?*

List the agent toolset under `tools` in the frontmatter of the Managed Agents file, then disable the two web tools by name in `configs`:

```yaml
tools:
  - type: agent_toolset_20260401
    default_config: {permission_policy: {type: auto}}
    configs:
      - {name: web_fetch, enabled: false}
      - {name: web_search, enabled: false}
```

Both entries are part of the pattern: one for `web_fetch` and one for `web_search`. The block sits beside `name` and `model` in a file such as `agents/summarizer.md`. An agent that needs the web, a research agent for example, sets both to `true`. Use `ant` 2.18.0 or later to apply the file.